A chief information officer is wary of consultancies selling tools they have never used. Hearing a pitch for an AI security platform, he asks whether the seller tried it at home first.

For Accenture's Cyber.AI, an agentic security platform that uses Claude Opus, the reported answer is yes. In Anthropic's May 21, 2026 article on its cybersecurity partners, Accenture said it validated at scale internally first, on its own global IT infrastructure. Security testing coverage rose from roughly 10% to over 80% across 1,600 applications and 500,000+ APIs. Scan turnaround fell from 3–5 days to under an hour.

The article says these results underpin what Cyber.AI delivers to clients. They are Accenture's figures from Accenture's infrastructure, which is the context the CIO should keep when he compares them with his own environment.